# Exercises with solutions: schemas and tools through Claude's OpenAI SDK compatibility layer

These problems concern Chat Completions requests sent to Claude with an OpenAI SDK through Anthropic's compatibility layer. `response_format` is the field that supplies a schema for JSON output, and `nullable` is a schema keyword that is not part of JSON Schema.

**1. A `response_format` schema for Claude Opus 5.6 puts `nullable` on a number, on an enum, on an object and next to a `$ref`. Which uses fail?**

The object and the `$ref` uses return a 400 error. The layer permits `nullable` on strings, numbers, booleans, arrays and enums. It rejects the keyword on objects, next to `anyOf`, `allOf` or `$ref`, and inside `allOf`.

**2. The same schema has a custom `x-order` keyword. On which models is that allowed?**

Claude 5.5 and earlier models are the exception that allows it. On the others, including Claude Opus 5.6, a keyword outside JSON Schema brings a 400 error.

**3. The reply parses as JSON but ends with `finish_reason: "length"`. Should the program keep it?**

No. With that finish reason the JSON can be truncated or missing, and on models later than Claude 5.5 it may not match the schema. Discard it, raise `max_tokens` or `max_completion_tokens`, and send the request again.

**4. The resend ends the same way. What next?**

Stop resending. Compare the prompt with the schema and confirm that they ask for identical keys and values.

**5. A script names a function in `tool_choice` to force a call. Is that portable across Claude models?**

It is not. Forced tool calls, whether by function name or `"required"`, return a 400 error on some models. Use `"auto"`.